**The Investment Banking / M&A tear sheet in S&P Global's plugin**

The Investment Banking / M&A tear sheet is a reference file, `references/ib-ma.md`, in the tear-sheet skill of S&P Global's partner-built plugin, published in the GitHub repository anthropics/financial-services. It describes a company profile written for a transaction, in which the company is a potential target, a potential acquirer or an entry in a pitchbook. Emphasis falls on strategic positioning, segment detail, business relationships and M&A activity. Valuation is expressed in transaction multiples, not as an investment thesis. The default length is 1-2 pages, because banking profiles routinely run onto a second page, especially when segment and M&A data is rich.